A team manager at a marketing agency prefers to tell her copywriters in person when she refuses them a bigger spending allowance. She noticed that they kept learning the news from an automated email before she could talk to them. That email comes from Anthropic: when a request is denied through the Claude API's Deny Spend Limit Increase Request endpoint, Anthropic emails the requester unless `suppress_notification` is set. This optional boolean is the only body parameter the endpoint accepts, so she adds it to the call:

```bash
curl https://api.anthropic.com/v1/organizations/spend_limit_increase_requests/$SPEND_LIMIT_INCREASE_REQUEST_ID/deny \
    -H 'Content-Type: application/json' \
    -H 'anthropic-version: 2026-10-21' \
    -H "Authorization: Bearer $ANTHROPIC_API_KEY" \
    -d '{"suppress_notification": true}'
```

Sending an empty body, `{}`, leaves the email switched on.